`github.com/anthropics/anthropic-sdk-go/v2` is the module path of version 2.0.0 of the Anthropic Go SDK, the Go library for the Claude API. No earlier release of the SDK uses API version `2026-10-21`; 2.0.0 is the first. The library requires Go 1.25+, is installed with `go get`, and is imported under the name `anthropic`.

```bash
go get github.com/anthropics/anthropic-sdk-go/v2
```